**Seeing which agents a coordinator may spawn in a Bedrock session**

In Claude Managed Agents on Amazon Bedrock, the agents that a coordinator may spawn as session threads are returned on the session with their full definitions. They sit in an `agents` array whose items are `BetaManagedAgentsBedrockSessionRosterEntry` values, next to a `type` field set to `"coordinator"`. The beta API object holding both fields, the session's resolved multiagent configuration, is `BetaManagedAgentsBedrockSessionMultiagentCoordinator`.

```
BetaManagedAgentsBedrockSessionMultiagent = BetaManagedAgentsBedrockSessionMultiagentCoordinator
```